**Sizing our export window for Claude Code terminal sessions: how far back can the Compliance API go?**

A colleague told me it's always 6 years.

**Answer:** Six years is only the default. Claude Code running on a user's machine produces local sessions, and the retention of local session transcripts depends on how your Claude Enterprise organization is configured:

| Organization setting | Retention |
| --- | --- |
| Default | 6 years |
| A finite custom conversation retention period is set | That period |
| HIPAA readiness is enabled | 30 days |

Check which row applies before you choose an export interval. These periods are for the local session endpoints (`/v1/compliance/apps/sessions/local`); remote session transcripts, such as Cowork in the cloud, have no default retention period.